**How to adapt the Linear × Claude Managed Agents bridge for your own use**

These steps apply to a fork of `managed-agents/linear` in anthropics/claude-quickstarts, the bridge that posts a Claude Managed Agent's replies into Linear issues. They follow the advice in the quickstart's skill.md. The bridge protects each reply with `linear_route_sig`, a signature stored in session metadata.

1. **Preserve the order of the signature steps.** The verify call belongs between the metadata read and the first Linear call. The delete of the signature belongs after the delivery.

2. **Check how long your runs last.** The signed text carries an issued-at time, and the bridge refuses a route older than 24 hours, so that a route whose delivery keeps failing does not stay live forever. A run that outlasts that window loses its reply. If yours do, raise `MAX_AGE_SECONDS` in `src/route-signature.ts`.

3. **Know what rotating the secret costs.** Changing `LINEAR_CLIENT_SECRET` invalidates the signatures of sessions still running. Their replies are dropped, with a log line.

4. **Limit what the sandbox can do.** As shipped, the agent runs `bash` and web fetch under `always_allow`, egress is unrestricted, and nobody approves a step. Handle it as you would a stranger's script. Put no secrets in the sandbox, and give a mounted repo or added MCP tools only the credentials a hostile issue should be able to use. To restrict the network, switch it to `limited` with an allowlist in `environments/linear-assistant.yaml`.

5. **Persist the Stop map for production.** The record of which Claude session serves each Linear session is held in memory. After a restart the bridge has no record of earlier runs, and Stop says so instead of claiming a stop. Store `linear_session_id → session.id` in Redis or a database. Replies are routed from `metadata` either way.